# Worked example: a Research Only run that hits an error

This walkthrough follows the instructions that the clinical-trial-protocol skill (anthropics/healthcare on GitHub) gives Claude, for a researcher who wants to survey similar trials for a drug.

1. **Start.** The skill is invoked, and Claude displays a welcome message with three choices: 1 for Research Only, 2 for Full Protocol and 3 for Exit. It waits for an answer. The researcher picks 1, which limits the run to Steps 0-1.
2. **Step 0.** Claude collects information about the drug. It has not yet opened the subskill file (the instruction file) for Step 1, since the skill forbids reading these files ahead of time.
3. **Step 1 begins.** Only now does Claude read `references/01-research-protocols.md`. Steps run sequentially, never in parallel.
4. **The MCP server is unavailable.** Claude explains how to install it. The work so far has been saved automatically in waypoints, the state files in `waypoints/`. The researcher installs the server and retries.
5. **The step returns an error.** Claude shows the subskill's error message and asks "Retry step? (Yes/No)". The researcher answers Yes, and Step 1 runs again. A No would have saved the current state and exited the orchestrator.
6. **Summary.** With Step 1 complete, Claude reads the waypoint files, generates a formatted markdown summary, saves it to `waypoints/research_summary.md` and displays the key findings.
7. **Next choice.** Claude offers to continue with the full protocol or exit.